A podcast producer's Windows capture tool ended an interview recording early, and the contractor who built it wants the log to show whether someone stopped it or the drive ran out of space.

The partner-built Zoom plugin in Anthropic's knowledge-work-plugins repository covers this in its Windows Meeting SDK reference. The `MeetingRecordingCtrlEventListener` template has an `onRecordingStatus(RecordingStatus status)` method with five cases: `Recording_Start`, `Recording_Stop`, `Recording_DiskFull`, `Recording_Pause` and `Recording_Connecting`. A normal stop and a full disk are separate values, and the full disk is the only one written to the error stream:

```cpp
case Recording_Stop:
    std::cout << "Recording stopped" << std::endl;
    break;
case Recording_DiskFull:
    std::cerr << "Recording stopped - disk full" << std::endl;
    break;
```

The remaining cases print "Recording started", "Recording paused" and "Recording connecting". A status outside the five goes to `default`, which prints "Recording status: " followed by the value.